"Test-set delta versus the starting point" is the measure by which a hill-climbing effort is judged once it ends. In the `/claude-api hillclimb` workflow, a Claude-powered app is improved through repeated eval runs and codebase changes. The delta is the difference between where the test-set number began and where it finished. Progress on the cases read while iterating is treated as process, and it is not the result.